A vendor of real-estate listing software deploys its description writer on whichever cloud each customer uses. The developer wants request logging and timing everywhere and asks whether some platforms or models will need a separate home-made wrapper around Messages API calls.

SDK middleware covers every platform listed below. It is the Anthropic SDK hook that runs your code before the HTTP client sends a request and after the response comes back. For the Messages API its status is Available, with all models, on these platforms:

- Claude API
- Claude Platform on AWS
- Claude Models on Google Cloud (Anthropic managed)
- Claude Models on Google Cloud (Google managed)
- Amazon Bedrock
- Amazon Bedrock (bedrock-runtime)
- Microsoft Foundry

The developer writes logging and timing as middleware and registers them at client creation, for example `middleware=[first, second]` in Python or `.addInterceptor(first).addInterceptor(second)` in Java.